**Counting retries when subagents are declined on the Claude API**

An agent hands a research question to three subagents, and two of their Claude API calls come back with `stop_reason: "refusal"`, followed by the agent's own call. The user sent one message, yet three refusals need handling. A counter shared across that user turn could be spent by the first subagent, leaving nothing for the others. Since refusals can multiply this way within a turn, the retry budget should be set for each request.